Someone who keeps control of the decisions every time they work with AI, and who guides the exchange using their own judgment, creativity and ethics, fills a role that Claude Academy teaches to students. In the AI Fluency for Students course, that steering decision-maker is called "the human in the loop," and the fifth lesson explores the idea.